An organization that releases Claude Code to a first wave of users before everyone else needs honest feedback from that group to shape the wider rollout. The request to make of them is small: put Claude Code on one or more real tasks during the week, then report the successes, annoyances, and surprises in the `#claude-code-pilot` channel. Anthropic's Claude Code communications kit supplies a draft for this purpose, the pilot / early-access variant of its launch announcement. Only members of the pilot cohort should receive it, since it is written for a phased rollout.